After hiding a finished memory-cleanup job from the list, Diego's script immediately makes a second request to pull that job's details for a log entry. Diego, who handles operations for a language-learning startup, wonders whether the extra request is needed.

It isn't. A successful (200) call to Archive a Dream, `POST /v1/dreams/{dream_id}/archive` in the Claude API's Dreams API, returns the `BetaDream` object, which describes the asynchronous job that reorganized a memory store. The example response includes `id`, `type` (`"dream"`) and `status`; the timestamps `created_at`, `ended_at` and `archived_at`; an `error` object with `message` and `type`; `inputs` and `outputs`; `instructions`; `model` with `id` and `speed`; `output_behavior`; `session_id`; and `usage`.

Diego can write his log entry from that response. Since the Dreams API is in research preview, these shapes may change without the deprecation period that stable endpoints get.